A chief information security officer at a mid-sized company reads about a malicious file found at a competitor. Her board asks a hard question: was anything like this ever on our machines, and if so, when and on which ones? Stairwell, a small cybersecurity company based in North America, sets out to give companies that answer. Anthropic's case study on Stairwell says the company helps protect businesses from sophisticated cybersecurity threats and gives them the confidence to know if, when, and where malware has ever been on their systems. Stairwell is a Claude Platform customer, and it uses Claude to analyze complex security data and summarize it.